**Company or organization** is the option to select when a company with no Anthropic organization creates a free account in the Verification Portal, where cloud accounts are linked. The usual entry point is signing in at https://portal.anthropic.com. People who sign in to the Claude Console through AWS or Google Cloud take a different route: they click **Open Verification Portal** on the Console's Grants or Programs page at https://platform.claude.com/settings/grants.